An alert counts as actionable in an oncall handoff only when a human did more than acknowledge it, and the answer is recorded as yes, no or once. That answer sits in a table whose columns are Alert, Count, Actionable? and Verdict. Rows go to the few monitors responsible for most fires, and the others collapse into one line: "`<k>` other monitors, `<n>` fires". Each row carries a link to the Slack thread that handled the alert and, if one exists, the incident channel. The table belongs to the `oncall-handoff` template in Anthropic's claude-tag-oncall plugin.